# Support note: the chat window freezes partway through a reply

A developer streams Messages API responses with the advisor tool enabled (beta, header `advisor-tool-2026-03-01`, tool type `advisor_20260301`). Text appears, stops for a while, and then continues. The developer suspects a dropped connection.

**Cause.** The advisor tool lets the executor, the model writing the response, consult a higher-intelligence advisor model in the middle of generation. That consultation is a separate sub-inference, and it is never streamed. The executor waits for it.

**What the client can observe, in order:**

1. A `server_tool_use` block named `"advisor"` announces the consultation.
2. The block's `content_block_stop` event marks the start of the silence.
3. Standard SSE `ping` keepalives arrive about every 30 seconds. A brief consultation might finish without any.
4. One `content_block_start` event delivers the whole `advisor_tool_result`. No deltas follow for it.
5. Executor output streams again, and a `message_delta` event carries a refreshed `usage.iterations` array with the advisor's token counts.

**Fix.** Show a "consulting advisor" indicator at step 2 and clear it at step 4. Do not wait for a `ping` to confirm that the call began, since none may come.

**Confirming afterward.** Look in `usage.iterations` for an entry with `type: "advisor_message"`. Its `model` field names the advisor, for example `claude-opus-5-6`, and its tokens are charged at that model's rates. The `type: "message"` entries belong to the executor and carry executor rates.

**A change that does not apply.** Lowering the request's top-level `max_tokens` limits only what the executor writes. Advisor output is capped by `max_tokens` on the advisor tool definition. A task budget applied to the executor is likewise untouched by advisor tokens.